**Q: Just checking before I go digging: hookify saves its rules as markdown files under `.claude/`, correct?**

Yes. Rule files for Anthropic's hookify plugin live in the `.claude/` directory, meaning the one in the project root and not the plugin directory. Their names follow the pattern `hookify.<name>.local.md`. For example, suppose you run this command:

```bash
/hookify Warn me when I use rm -rf commands
```

Hookify analyzes the request and creates `.claude/hookify.warn-rm.local.md`. Other examples in the hookify README use the same naming pattern, including `.claude/hookify.dangerous-rm.local.md` for a single-pattern rule and `.claude/hookify.sensitive-files.local.md` for a rule with several conditions.